After retiring, an engineer plans to release a small woodworking calculator and let users adopt newer editions of its license. His hesitation is simple: could someone pick a future edition and leave him with duties he never agreed to?

Section 14 of the GNU General Public License version 3 (GPLv3) says no. Later license versions may give the licensee, meaning the person using the program under the license, additional or different permissions. However, "no additional obligations are imposed on any author or copyright holder as a result of your choosing to follow a later version." A user's choice can change what that user is permitted to do, and it adds nothing to what the engineer owes. The wording is reproduced in THIRD_PARTY_NOTICES.md in Anthropic's anthropics/skills GitHub repository, which includes GPLv3 for FFmpeg 7.0.2.